SEP-2322, the Model Context Protocol (MCP) proposal for Multi Round-Trip Requests created on 2026-02-03, describes how elicitation, a server's request to the client for more information, worked before it. First the client sent a tool call request. The server instance that received it opened an SSE stream and sent the elicitation request on that stream. The client then sent the elicitation response as a separate request. Finally, the original server instance sent the tool call result on the same SSE stream it had opened earlier.